A festival-ticketing assistant finds a show, checks the remaining seats, and then holds a pair. One developer believes that this sequence depends on reasoning between the steps. Another is surprised to see reasoning in the middle of a single response.

Both points concern interleaved thinking on the Claude API. Interleaved thinking changes where thinking blocks appear, and it isn't a condition for multi-step work: Claude can chain tool calls with it or without it. The three-step booking is therefore possible either way.

The feature covers client tools and server tools alike. With server tools, one response can contain thinking blocks between its calls, which explains the second developer's observation. The assistant's display code should walk through every block in the response instead of expecting thinking only at the top.